**Open scripts after a refusal or error**

Open scripts are the short programs, written by the agent to make tool calls, that haven't finished in a Claude Managed Agents (beta) session with async tools. They can outlast the agent: a model refusal or an error may stop it while they stay open and keep the session `running`. Session runtime continues to accrue the whole time those scripts work. Accrual is also possible during periods in which the server has paused them.